A data engineer merging plant records sees ERP timestamps and asks which clock they follow. A date and time without a zone cannot satisfy the format she has been handed.

In the Claude for Manufacturing plugin, the consolidated-dataset contract requires every row's `as_of` to be a timestamp with a zone. The data-consolidate skill finds the zone differently for each ERP:

- **NetSuite:** the record gives a date and time. The zone comes from the account's company preference or, failing that, from the source-clock row for NetSuite in the `## Plant context` block, the plant's profile.
- **Infor M3:** the zone is the server clock, `ARS200MI_ServerTimeZone`, or the source-clock row for M3.

When neither option is available for a record, the skill invents nothing and marks the row's `as_of` date-only with a flag.